Six things about Claude Tag can appear in the Terraform configuration of a Slack workspace: whether Claude is on (`enabled`), where its sessions run (`environment_id`), what it does while a Slack guest is in a channel (`guest_policy`), the instructions it is given (`instructions`), which model it uses (`model`), and how it takes part in a channel (`reply_mode`, which only a channel takes). None of the six is mandatory. They are the optional attributes of `settings` in the Anthropic Terraform provider's `anthropic_beta_claude_tag_slack_workspace` resource.